Switching an agent from `claude-opus-5-5` to `claude-opus-5-6` in the Claude Managed Agents beta can change more than the model. If the update names only the new ID, the inference geo pin is cleared and the effort level resets to the new model's default. The cause is that a supplied `model` replaces the stored object as a whole. An omitted `effort` survives only when the `id` stays the same. To carry both settings across the switch, restate `effort` and `inference_geo`, as in this Python call:

```python
client.beta.agents.update(
    agent.id,
    model={"id": "claude-opus-5-6", "effort": "high", "inference_geo": "us"},
)
```